**Q: I found a Substack tutorial on Claude Managed Agents. If it disagrees with the docs about a request format, which one would the launch-your-agent skill follow?**

It would follow the official material. The examples bank of Anthropic's launch-your-agent skill acknowledges that community walk-throughs of Claude Managed Agents exist, including Substack and blog tutorials and a third-party onboarding repo. Its instruction to Claude is that these are "fine as colour, but always defer to the official docs/cookbooks for API shapes."

A community post can therefore serve as background or illustration during a session. The structure of API calls and configuration is to come from Anthropic's docs and cookbooks, such as the notebooks in `managed_agents/` of the anthropics/claude-cookbooks repository.